Twenty-five tools against ten is the gap between QuickDesign's command-line binary and Phase 1 of its MCP server. Because the `quickdesign` CLI reaches all 25 and is described as faster, a person already working in Claude Code with the CLI installed is better served staying there. For that reason the quickdesign skill instructs Claude: "Don't push MCP on Claude Code users."